`created_by_actor_id`, `updated_by_actor_id` and `archived_by_actor_id` are read-only String attributes of the `anthropic_service_account` resource in the Anthropic Terraform provider (public beta). Each holds the tagged ID of an actor, prefixed `user_` or `svac_`. In order, they identify the actor that created the service account, the actor that last updated it and the actor that archived it.